# Questions About Stopping, Redirecting and Rewinding Claude Code

**What does a single `Esc` do?**
It halts Claude at once. Claude Code cancels the tool call in progress, and Claude waits to be told what to do. One exception applies: when messages are already queued, Claude Code sends those next.

**What does pressing `Esc` twice do?**
It rewinds to a previous state using checkpoints, which are snapshots of the files Claude edits. Asking Claude to undo is the alternative. Only file changes are covered, and symlinked and hard-linked files are skipped during a restore.

**Can I correct Claude without halting it?**
Yes. Type the correction and press `Enter`, and it shows up as queued in the conversation. If tool calls are running, Claude reads your message right after they finish, still in the same turn, and adapts before its next step.

**Which should I use, `Esc` or a queued message?**
Press `Esc` when the current tool call should not finish. Queue a message when the current calls can complete and you want to change what follows.

**Are checkpoints the same as git history?**
No. They are kept apart from git, and they are still there when you resume a conversation.

**If the first result is wrong, should I begin again?**
Iterate instead. Claude Code works as a conversation in which you state what you want and then refine it:

```text
Fix the login bug
```

```text
That's not quite right. The issue is in the session handling.
```

Claude adjusts its approach after the second message.